The Decision Tree Navigation skill in Anthropic's bio-research plugin holds that most trainees should spend more time on their project's decision tree, meaning the set of branch points where a project could take another path. It also says that at any decision point a researcher should rarely follow the plan from 2 years ago, because a better alternative will exist. Its reasons are that initial experiments have taught lessons, new papers have been published, technology has advanced and assumptions have been tested.